**Closing Claude Desktop when it refuses to quit**

If the Claude Desktop app stays open when you try to quit, the way out depends on your operating system. Windows users end the Claude process in Task Manager, which opens with Ctrl+Shift+Esc. On a Mac, try Cmd+Q; should the app ignore it, press Cmd+Option+Esc, pick Claude in the list, and click Force Quit.